**Q: I'm writing a thin typed wrapper around the Claude API call that retrieves an environment. Which request headers should my wrapper accept, and what types are they?**

The beta Get Environment endpoint (`GET /v1/environments/{environment_id}`) lists three headers, and all three are marked optional:

- `anthropic-version`: a string.
- `anthropic-beta`: an array of `AnthropicBeta` values, so model it as a list rather than a single string.
- `anthropic-workspace-id`: a string.

Although they are optional in the header list, Anthropic's curl examples for this endpoint all set `anthropic-version: 2026-10-21` and `anthropic-beta: managed-agents-2026-04-01`. The `anthropic-workspace-id` header appears in the Claude Platform on AWS example. Authentication is supplied separately: the direct API example uses `Authorization: Bearer $ANTHROPIC_API_KEY`.